**No `node`, no `bun`: where case scores come from**

On a machine lacking both `node` and `bun`, the hillclimb report builder of the `claude-api` skill cannot be run. A hand-built results page then works out each case's score from `results.jsonl`, following the builder's method. That route is only for this situation. Whenever one of the two runtimes is present, run the builder and take the per-case values from the file it writes, `trajectory/scores.tsv`.